**Why closely spaced requests gain the most**

Several requests that share content and arrive close together, such as turns in an active chat with Claude, are the best fit for reusing saved computation. The reason is that the saved work does not last long. The Claude Academy course "Claude with Amazon Bedrock" gives it a lifespan of 5 minutes. That figure is the lifetime of the cache in prompt caching, the feature that stores Claude's work on an input for follow-up requests.